`--format` accepts seven values in the Anthropic CLI (`ant`), the shell client for the Claude API:

- `auto`, the default, which gives indented JSON
- `json`
- `jsonl`
- `yaml`
- `pretty`
- `raw`
- `explore`, an interactive TUI

It is a global flag. One exception to the default applies at a terminal: with no `--format`, list and retrieve commands (and `stream` before `ant` 2.17.0) open `explore`.

```sh
ant models list --format jsonl
```